**Q: After resuming a turn that got cut off, my stream handler showed some of the same output twice. Is that a bug in the Python SDK?**

It's expected. With `resumption` enabled and the `resumption-2026-10-08` beta, a response can stop in the middle of a content block. When you resume that turn in `client.beta.messages.stream()` of the Anthropic Python SDK, the new response repeats the output of the block that was cut off. The repeats are marked: events for the repeated output have `replayed` set to `True`, so a handler that iterates events can check that flag and leave them out of its display. If you only need the text, read from `.text_stream`, the iterator over text deltas, which skips the replayed events for you.